**Admin API keys in the Anthropic Java SDK**

Admin API keys became readable, updatable, deletable and listable in Anthropic Java SDK 3.22.0 (2026-12-14). That release also allowed the API key list to be filtered by type and principal, and added a `key_type` field. Deletion did not last: version 3.26.0 (2026-12-21) removed the endpoint that deletes Admin API keys.